Each night an agent on the Claude API reconciles an online shop's inventory, calling stock and order tools dozens of times. The logs are full of lines such as "Now I will check the next supplier." Nobody reads them, and the job finishes later than the team wants.

Where no one reads the text an agent writes between tool calls, an instruction to omit it is a latency change worth testing, because each unwritten token comes off the time to finish. A prompt line might read:

```
Do not write commentary between tool calls.
```

The change carries a risk. Commentary can help keep the model on track on long tasks, so removing it can cost quality. The developer runs the agent with and without the instruction on an eval of past reconciliations, including the longest ones, and keeps it only if accuracy holds.